**Do I need to build a signed client assertion for my public client before users can log in with Claude?**

No. A public client sends no client assertion when it uses signing in with Claude, which is in beta. Out of the client authentication parameters, the only one it sends is `client_id`.

Being a public client also doesn't narrow how you start the flow. You can use a standard authorization request, where the parameters go in the query string, or a pushed authorization request, where they go in a request body to `https://auth.claude.com/v1/oauth/par`. Both are open to public clients, and `client_id` remains the single client authentication parameter.